Ingrid, a recruiter, is signed in to all her job boards in Chrome, yet Claude keeps opening them in the desktop app's side panel. She has been typing "use Chrome" into every request.

If her Team or Enterprise organization has both the built-in browser and Claude in Chrome turned on, she can set this once with **Preferred browser**. She goes to **Settings > Capabilities** and looks for **Where Claude works**. When that section isn't there, the option is in **Settings > General** under **Tasks**. In the legacy layout, where the message box shows **Chat** and **Cowork**, it is in **Settings > Cowork**. The two choices are **Built-in browser** and **Chrome (Claude in Chrome)**. Ingrid picks the second, so Claude opens Chrome first and works with the accounts she is already signed in to.